Which quality checks a new Claude Code plugin receives in the plugin-dev workflow depends on what it contains. A plugin with hooks has `hooks/hooks.json` run through `validate-hook-schema.sh`, its hook scripts tried with `test-hook.sh`, and its use of `${CLAUDE_PLUGIN_ROOT}` confirmed. One with agents has its agent files passed to `validate-agent.sh`, alongside a look for specific triggering conditions and clear `<example>` blocks. Skills go to the skill-reviewer agent, which looks at writing style, description quality and progressive disclosure, meaning lean skills with references and examples. These conditional reviews belong to Phase 6 (Validation & Quality Check) of `/plugin-dev:create-plugin`.